An indie game studio prototyped a dialogue tool directly on the Claude API, relying on enforced argument formats for its quest-editing functions. A publisher deal may push the work to Google Cloud or Microsoft's platform, and the lead developer asks whether the feature exists there as more than a preview.

The feature is strict tool use, where `strict: true` on a tool definition makes Claude's tool inputs follow a JSON Schema. Its status is stable on each of these platforms:

- Claude API
- Amazon Bedrock
- Amazon Bedrock (bedrock-runtime)
- Claude Platform on AWS
- Claude Models on Google Cloud (Anthropic managed)
- Claude Models on Google Cloud (Google managed)
- Microsoft Foundry

Both of the studio's candidates are covered, including either form of the Google Cloud offering. The studio still needs a model that supports the feature, such as claude-sonnet-5-6.